A coding assistant that mentions a nearby bug without repairing it, and extends the current structure of the code, may be responding to something the prompt left out. In Anthropic's tests on small coding tasks, Claude Fable 5.2 leaned toward both behaviors when the prompt was silent on who the code belongs to. A statement of code ownership therefore matters in prompts for Claude Fable 5.2, and its absence can surface this pattern with no change to the calling code.